To decide which students go in the below, at or above group for a science lesson, a teacher needs a placement signal for each tier and the evidence behind it. Anthropic's `k12-lesson-differentiation` skill supplies the signals as bullets capped at 15 words apiece. The evidence takes one sentence, which cites an earlier Claim / Evidence / Reasoning (CER) exit ticket or, lacking formative assessment (FA) data, says "Default profile applied — no FA data available". Placements can be revised and should be looked at again once the formative check is done. All of this appears in the teacher plan under the heading Tier Grouping.